**`time.monotonic()` and `asyncio.wait_for()` as poll deadlines**

`time.monotonic()` and `asyncio.wait_for()` are the two ways to give a hand-rolled Python poll loop for Claude Managed Agents events a hard wall-clock deadline. With `time.monotonic()`, you track elapsed time at the loop level and bail out explicitly once the deadline passes. With `asyncio.wait_for()`, you wrap the call. One of them is needed because the read timeouts in `requests` and `httpx` are per chunk and reset on every byte.